`anthropic-version` and `anthropic-beta` are the two headers defined for `GET /v1/organizations/claude_code/managed_settings/rbac_group_default`, the beta Claude API endpoint for default Claude Code managed settings in Claude Enterprise organizations. `anthropic-version` is a string and is optional. `anthropic-beta` is an array of AnthropicBeta values and is required; it must contain `ce-claude-code-managed-settings-2026-10-06`, or the request returns `404`.